**What is Helix GenoSphere in the Claude marketplace? I saw the name and assumed it was some kind of visualization tool.**

Helix GenoSphere is a data-query plugin listed in the Claude marketplace. Its tagline there reads "Query human genomics & longitudinal clinical data," and its job is to bring the Helix GenoSphere™ dataset directly into Claude so that you can ask questions of that data from inside Claude. The dataset pairs exome sequencing of research participants with linked longitudinal electronic health record (EHR) data, which is why the plugin covers both genomic questions and clinical ones. Visualization is not among the features that the listing names; it presents the plugin as a way of querying the Helix GenoSphere™ data.